Enrique Clark runs a real-estate listing writer that depends on an experimental Claude capability. His way of noticing changes is a script that calls the Claude API each morning and compares the result with yesterday's, and he has no plan for whom to ask if live traffic breaks.

The capability is a beta feature, enabled with the `anthropic-beta` header or the SDK's `betas` parameter. Betas may have breaking changes with notice, and they may be deprecated or removed, so tracking them matters.

Each need has its own channel. Updates to beta features are published in the release notes, so Enrique should read those to follow the beta he relies on. For help with a production issue, such as a problem in the live listing writer, he should contact Anthropic support at https://support.claude.com/.